Timing is the question for a solo developer who sells a résumé builder. He changed the OAuth app behind his live server, the change sent the app into review, and his pending connector review request was canceled. He has set himself a reminder to resubmit first thing tomorrow.

The reminder should depend on an event rather than a date. His request was for sign-up from your connector, the Claude Platform feature whose dialog box offers **Continue with Claude** to people adding a connector. When a change to the app starts a review, an open connector review request is canceled, and its connectors go back to **Test link only** or **Not approved**. The time to request the connector review again is after the app's review ends.

Meanwhile the dialog box stays off for his listing until Anthropic turns it on. Signing in with Claude is in beta, so this behavior can change.